**400 error when setting `injection_location` on a vault credential. Why?**

Two validation rules on `environment_variable` credentials in Claude Managed Agents (beta) return that status. The `injection_location` object has `header` and `body` booleans that say where the real secret is substituted into outbound requests.

First, at least one location has to remain enabled. A create or update that would leave both off is rejected with a 400. Because updates merge per field, sending `{"header": false}` to a header-only credential triggers this, even though the request names just one field.

Second, explicit `null` is not accepted, whether for the whole object or for `header` or `body`. That 400 carries the message "omit the field instead", so remove the key from the request.